**I've always read the refusal fields straight off `stop_details` in my Ruby code. That's still fine on the beta types, right?**

Not since Anthropic Ruby SDK 2.25.0, released on 2026-12-22. In that version `stop_details` became a union in the beta types, meaning the value can be one of several types and is not always a refusal. Your code needs to check the type of `stop_details` before it reads a refusal's fields.

The same release added `schema_enforcement_failed` to the beta `stop_details` types, so that is one of the cases a type check should expect. The change to a union was reported for the beta types, so review the code that handles beta responses when you upgrade.